**Does LawVu for Claude only cover matters? I was told there's nothing in it for contracts.**

Contracts are covered too. LawVu describes its platform for in-house corporate legal teams as including contract lifecycle management, and its Claude marketplace listing names six contract tools:

- `create_contract`
- `get_contract`
- `get_contract_creation_schema`
- `join_contract`
- `add_contract_status_message`
- `delete_contract_status_message`

Each of these has a matter counterpart with a parallel name in the same list, such as `create_matter` for `create_contract` and `join_matter` for `join_contract`. The listing also says users can search and retrieve both matters and contracts in natural language from within Claude.